When an agent in Claude Managed Agents produces something your application needs to keep, such as a report or a processed data file, you retrieve it with the beta Files API. From TypeScript, that means listing the session's files with `client.beta.files.list` and then fetching them with `client.beta.files.download`. This route covers the files that the agent wrote, while the session ran, to the path `/mnt/session/outputs/`.